A teacher of multilingual learners needs a translated worksheet for several students and a diagram to show on the classroom projector. She asks where those extras will end up alongside the regular handouts.

Under the `k12-lesson-differentiation` skill for Claude for Teachers, each lesson has one Design canvas, which holds printable US-Letter pages called artboards, one per sheet of paper. Translations or an extra printable go on their own page of that same canvas, as another series of artboards. A graphic the teacher projects is handled differently: it goes on its own Design canvas page named "Teacher figures". So her translated worksheet gets a separate canvas page with its own run of artboards, and the projected diagram sits on "Teacher figures" instead of on a page the students receive.